Tomás teaches programming at a community college. While preparing a class he noticed that one of the Claude Cookbooks notebooks had a bug, and he has pushed a fix to a branch. He wonders how much to write when he proposes the change, since the edit itself is only a few lines.

The contributing guide for the anthropics/claude-cookbooks repository spells out what a pull request description should contain. It lists four items:

- what changes were made
- why they were made
- how to test them
- related issue numbers

Tomás therefore writes a sentence naming the lines he changed, a sentence explaining the bug that prompted the edit, and the steps a reviewer can follow to confirm the notebook now behaves correctly. He found the bug already reported on GitHub, so he adds that issue's number as well.